WooCommerce Sales & CRO - Automations.app, a Claude marketplace plugin, supports a plan-then-test sequence for a WooCommerce store. In the planning step it is used for four things: popups, signup forms, email campaigns and cart recovery. After planning, the plugin is used to test which of the changes drive more sales and profit.